An organization that wants its policy present whenever its developers launch Claude Code needs instructions that no single developer can leave out. The CLAUDE.md location for this is called managed policy. CLAUDE.md files hold the guidance Claude reads at launch, and this particular one sits at the organization level under the control of the platform team. Developers still add their own user, project and local files, which stack with it, but they have no way to exclude the managed policy file.